The top-level `model` field of a Claude API response names the model that produced the returned message. Under server-side fallback, a beta that retries refused requests on another model, this can be a fallback model instead of the requested one. The signal that a fallback model ran sits elsewhere, as a `fallback_message` entry in `usage.iterations`. In this excerpt, claude-opus-4-8 ran as the fallback:

```json
{
  "type": "fallback_message",
  "model": "claude-opus-4-8",
  "input_tokens": 412,
  "output_tokens": 264,
  "cache_read_input_tokens": 0,
  "cache_creation_input_tokens": 0
}
```

A turn that the requested model answered has neither that entry nor any `fallback` block.